# How to Run `/privacy-legal:dpa-review`

The dpa-review skill in Anthropic's privacy-legal plugin (repository anthropics/claude-for-legal) reviews a Data Processing Agreement (DPA) and produces a draft for attorney review.

**Starting it.** Supply the agreement as a file, a Drive link or pasted text:

```
/privacy-legal:dpa-review customer-dpa.pdf
```

The skill's description also names the occasions for using it: the user says "review this DPA", "check this data processing addendum", "customer sent their DPA" or "is this DPA okay", or attaches a DPA.

**What the skill instructs Claude to do.**

1. Load the DPA playbook from `~/.claude/plugins/config/claude-for-legal/privacy-legal/CLAUDE.md`. A playbook that still holds placeholders halts the run with a prompt to complete setup.
2. Obtain the DPA and work out the direction, meaning whether your organization is processor or controller.
3. Go through the agreement term by term against the appropriate playbook row.
4. Run a consistency check against your privacy policy.
5. Produce a review memo with redlines, saved according to house style.

**What it reads.** Two sections of that configuration file feed the review: `## DPA playbook` and `## Privacy policy commitments`. The second is read because a DPA can't contradict what your privacy policy promises.

**A question you may see.** The skill looks at `## Matter workspaces` in the practice-level CLAUDE.md. In-house users have `Enabled` set to `✗` by default, in which case practice-level context is used and the matter machinery stays out of sight. If workspaces are enabled and no matter is active, the skill has Claude ask which matter the work belongs to. You answer by running `/privacy-legal:matter-workspace switch <slug>` or by saying `practice-level`.